**Travellers who go off to compare flights**

Users of a trip planner built on Claude chat quickly, then leave for a quarter of an hour to check fares. Logs show 4 such gaps in 50, and almost none over an hour. Each return re-bills the whole itinerary history.

The 1-hour duration of Claude prompt caching fits this pattern. The default cache lasts 5 minutes, so these pauses expire it. On any Claude model, use the 1-hour duration once about 1 gap in 20 or more between requests falls between 5 minutes and an hour and few gaps run over an hour. Set it when the conversation starts.

Check the model first, because model-specific guidance takes precedence over this general rule. On Claude Fable 5.2, Claude Fable 5.1, Claude Opus 5.5 and Claude Sonnet 5.5, keeping the 5-minute cache warm with small refresh requests can cost less.